Troubleshooting articles, as defined by the `/kb-article` skill in the customer-support plugin of Anthropic's knowledge-work-plugins repository, exist to diagnose and resolve a specific problem. The title describes what the user sees, the Cause section stays brief and free of jargon, and the Solution offers a primary fix followed by an alternative:

```
# [Problem description — what the user sees]

## Symptoms
- [What the user observes]

## Cause
[Why this happens — brief, non-jargon explanation]

## Solution
### Option 1: [Primary fix]
[Steps]

### Option 2: [Alternative if Option 1 doesn't work]
[Steps]

## Prevention
[How to avoid this in the future]

## Still Having Issues?
[How to get help]
```